`cmek_not_ruled_out` and `cmek_operation_unsupported` are two of the error codes that Claude Tag's Create Bundle Credential endpoint can return, and both have HTTP status 400. That beta endpoint, `POST /v1/organizations/claude_tag/bundles/{bundle_id}/credentials`, stores a credential (a secret for an outside service) in a Bundle. As with its other specific errors, the code is the value of `error.details.error_code` in the response body.